`ANTHROPIC_ENVIRONMENT_KEY` holds the environment key in this Python setup for a self-hosted sandbox worker in Claude Managed Agents (beta). That key authorizes posting the results of custom tools (tools your code runs), so the worker needs no Claude API key to return them. It is passed to the client as `auth_token`:

```python
import os
from anthropic import AsyncAnthropic

environment_key = os.environ["ANTHROPIC_ENVIRONMENT_KEY"]
async with AsyncAnthropic(auth_token=environment_key) as client:
    ...
```

On Claude Models on Google Cloud (Anthropic managed), a worker you write yourself uses Google Cloud credentials instead.